**Q: Am I right that in the Zoom Video SDK for Web, `user-updated` is the event I'd watch to learn that a participant muted, and that I should then re-read the user list?**

Yes. `user-updated` signals participant state updates in the Zoom Video SDK for Web, such as mute or video changes. The handler shown in the partner-built Zoom plugin's Video SDK Web reference (anthropics/knowledge-work-plugins) re-checks participant states by calling `client.getAllUser()` on the SDK client:

```javascript
client.on('user-updated', (payload) => {
  // Re-check participant states
  const users = client.getAllUser();
});
```

Each object in `users` includes a `muted` boolean for audio and a `bVideoOn` boolean for video, so the refreshed list tells you the current state of every participant.